**Our support bot lets users attach screenshots and big manuals, and sessions run for ages. What should it do when the Claude API answers 413?**

Send less. A 413 `request_too_large` means that the request body is over the maximum size or the image data is too large, and the fix is to reduce the input before calling again. Each of your three inputs has its own remedy:

- Truncate the conversation history for long sessions.
- Compress or resize the screenshots.
- Split the large manuals into chunks.

Repeating the unchanged request is pointless, as 413 isn't retryable. Keep this path separate from context-window overflow, which the Claude API reports as a 400 `invalid_request_error` with `prompt is too long`.